Amira is a technical writer who maintains her team's product specs. She wants to know whether Claude, connected to the platform that holds them, is limited to reading or also has tools for drafting new documents, changing existing ones and finding them.

The specs live in Productboard, and the Productboard connector in the Claude marketplace lists tools for creating, reading, editing and searching documents. They include:

- `documents_create_document`
- `documents_get_document`
- `documents_edit_document`
- `documents_replace_document_content`
- `documents_search_product_documents`
- `documents_get_document_guide`

The names answer her question. One refers to creating a document, one to getting one, two to changing content by editing or replacing it, one to searching product documents, and one to getting a document guide. All six belong to the connector's 13 `documents_` tools. They become usable only after a Productboard workspace admin turns on MCP access.